**Q:** I've been calling `detachVideo()` with just a user ID in the Zoom Video SDK for Web. Can I target one particular element on the page instead?

**A:** Yes, by passing the element as a second argument. The call `stream.detachVideo(userId, specificElement)` detaches that user's video from one specific element. The video-rendering guide in the partner-built Zoom plugin for Claude looks the element up with a selector of the form `#video-${userId} video-player`, which matches the `video-player` element inside the container whose ID is `video-` followed by the user ID:

```javascript
const specificElement = document.querySelector(`#video-${userId} video-player`);
await stream.detachVideo(userId, specificElement);
```